**How to Draft a Blog Post with the `content-creation` Skill's Template**

The `content-creation` skill in Anthropic's marketing plugin lays out a five-part blog post and pairs it with style advice. These steps follow both. The "primary keyword" is the main search term the post targets.

1. **Write the headline.** Make it clear and benefit-driven, and include the primary keyword. Aim for 60 characters or less for search engine optimization (SEO).
2. **Draft an introduction of 100-150 words.** Hook the reader with a question, a statistic, a bold claim or a relatable scenario. Say what the post will cover and use the primary keyword.
3. **Build 3-5 body sections.** Give each one a descriptive H2 subheading (a second-level heading), and use H3 for subsections. Keep each section to one core idea and support it with evidence, examples or data.
4. **Close in 75-100 words.** Summarize the key takeaways, reinforce the main message and add a call to action.
5. **Add the meta description.** Keep it under 160 characters, include the primary keyword and write it to compel the click.

Then revise the prose. For a broad audience, the skill recommends an 8th-grade reading level, adjusted upward when readers are technical. Paragraphs should run 2-4 sentences, with a subheading every 200-300 words. Bullet points and numbered lists break up the text. Check that every section contains at least one data point, example or quote, that sentences use active voice, and that the key information in each section comes first.